`option.WithJSONSet()` reads its first argument as an sjson path, the syntax of the tidwall/sjson project, which lets this Anthropic Go SDK option set fields nested inside a Claude API request body. The `Foo` types below are made up for illustration and are not part of the SDK. The path `data.last_name` adds `last_name` with the value `Doe` inside the body's `data` object.

```go
params := FooNewParams{
	ID: "id_xxxx",
	Data: FooNewParamsData{
		FirstName: anthropic.String("John"),
	},
}
client.Foo.New(context.Background(), params, option.WithJSONSet("data.last_name", "Doe"))
```